**How marketing-claims-review closes its output**

The marketing-claims-review skill in Anthropic's claude-for-legal repository finishes with a next-steps decision tree, as laid out under `## Outputs` in the product-legal plugin's CLAUDE.md configuration file. Five default branches exist: draft the X, escalate, get more facts, watch and wait, and something else. The skill calls them "a starting point, not a lock-in" and tells Claude to customize the options to what the review just produced. The lawyer picks the branch.